Anthropic's "The enterprise guide to securing coding agents" describes leaked credentials and privilege abuse as its first risk. It warns that an agent can leak anything it can read, including credentials like a long-lived AWS access key or GitHub token. Likewise, a compromised or overeager agent can misuse anything it is able to do. The guide says credentials should be short-lived and scoped to the task or job, not to the developer's full access.